Researchers, clinicians and healthcare developers each have tasks that Anthropic addressed with Agent Skills for Claude. Cross-referencing coverage requirements, clinical guidelines and patient records is done by prior authorization review. More accurate code for health data interoperability is the aim of FHIR development. Framing research questions belongs to scientific problem selection, and faster protocol development for clinical research belongs to clinical trial protocol generation. Managing genomic pipelines and single-cell RNA sequencing with scVI-tools and Nextflow deployments is supported by the bioinformatics bundles.